Updating a tool's description or schema in a running Claude API conversation conflicts with the preserved-thinking prefix check, which expects everything ahead of a replayed `thinking` block to stay as it was. Outside of beta features, the developer has one option: offer the revised text under a different tool name, since nothing append-only can redefine an existing name. Keeping the same name is possible only in beta, by appending a `tool_addition` block that holds the new definition. The beta that enables this is `inline-tools-2026-09-15`.